A school timetabling assistant on Claude Opus 5.6 never rewrites past messages, yet some long-lived chats fail with a "bound to a different conversation" 400 error. The failures began the morning a colleague added a room-booking tool to the MCP server that supplies the assistant's tools.

When a thinking block (the model's reasoning from an earlier turn) is sent back, the API verifies that the system prompt, tools, and messages before it haven't changed, and Claude Opus 5.6 returns this error by default on a Messages API request that fails. Two causes are easy to miss. A change in an MCP server's tool list can fail the check, and so can leaving an empty thinking block out of the history.

The developer should keep empty thinking blocks in the history. Migration fixes or prompt adjustments that alter the system prompt or tools belong in new conversations.